The Framer plugin is listed in the Claude marketplace on claude.com, under the tagline "Design, update, and publish websites with Framer". It lets a user work on Framer websites from a chat with Claude. The plugin covers three kinds of work on such a site: designing it, updating it and publishing it.